**Is the migrated app better than the old one?**

After a migration, what a team asks about its Claude app is comparative: which version handles a given input better? A grader can answer that directly. For each case, a judge model is shown the input along with one output from the current system and one from the baseline, and it selects the stronger of the two, with or without a short rubric. Any v1 versus v2 question can be framed the same way. The name for this grader is pairwise blind comparison.